**Self-test: four questions on where Claude Opus 5 facts are published**

Claude Opus 5 (`claude-opus-5`), released July 24, 2026, is a legacy model that is still available, and Claude Opus 5.6 is the current Opus model. Try each question before reading its answer.

**1. A nightly job sends thousands of requests through the Batch API and reuses a cached prompt. Which page lists the rates for both?**
The Claude Platform Pricing page, https://platform.claude.com/docs/en/about-claude/pricing. It holds the full price list, with batch discounts and prompt caching rates included. On Claude Opus 5, batch requests get 50% off input and output, and a cache read costs $0.50 per million tokens. Cache read prices vary from model to model, so look up the model you actually call.

**2. Someone wants to read the system prompt that Claude Opus 5 runs with in the Claude apps. Is it public?**
Yes. It is at https://platform.claude.com/docs/en/release-notes/system-prompts/overview#claude-opus-5, and it is the prompt that Claude Opus 5 uses on claude.ai and in the Claude apps.

**3. How was Claude Opus 5 evaluated for safety?**
The system card answers this. The Claude Opus 5 system card, at https://www.anthropic.com/claude-opus-5-system-card, reports the model's safety evaluations.

**4. A roadmap runs eighteen months ahead and uses three different Claude models. Where do you check how long each one is committed to stay available?**
On "Model deprecations", https://platform.claude.com/docs/en/about-claude/model-deprecations, which gives lifecycle status and retirement commitments for every Claude model. Claude Opus 5 has the status Active (legacy) and a retirement date not sooner than July 24, 2027.